Two friends co-developing a birdwatching log each move from Claude Max to Claude Ultra in the middle of a billing cycle, to get a larger monthly Claude API credit. One of them pays through Google Play and wants to know when to expect the larger amount.

An upgrade from Max ($100 USD a month in API credits) to Ultra delivers prorated API credits right away, followed by $200 USD each billing cycle. Google Play subscriptions follow a different timeline: the $200 USD credit arrives later, by the next renewal at the latest.

The Google Play subscriber should therefore schedule heavy testing only after the credit shows up. Both friends can check their balances under **Promotional credits** on the Claude Console Billing page (`platform.claude.com/spending/billing`).